**Q: Would a very short prompt like "be a helpful support agent" be enough? I'd rather let Claude figure out the rest.**

Probably not. A customer support prompt for Claude has two jobs, and that line does only one of them. It leaves Claude free to take on many kinds of inquiries, but it supplies almost no direction or context for responding appropriately: nothing about your company, your products or which topics are in scope.

The opposite mistake is a prompt so rigid that it can't cope with the wide range of things customers ask. Aim for both qualities. Anthropic's car insurance example gives Claude a role plus blocks of company and product information. It writes that prompt in parts, one task at a time.